Structure & Identity, Access, Governance, Spend, and Visibility, the five Claude Enterprise rollout decisions taught in the Claude Academy course "Deploying Claude Enterprise with Confidence," are organization-wide settings. They take Owner-level access in the Claude Enterprise organization. That requirement applies to the settings themselves; a learner can still finish the course without Owner access.